One platform sends Anthropic a customer's name and some metadata, and another sends nothing at all about its customer. Both are acceptable on Claude Platform, because the platform decides how much to share and identifying information isn't required. Whatever the first platform sends is not verified by Anthropic. The record in both cases is a user profile, which separates an end customer's Claude API requests from the platform's own and from other customers'.